**Q: Where does modernize-verify put the files from its new-input tests, and what do they look like?**

During the fresh-input check, which uses inputs development never tried, the Code Modernization plugin's `modernize-verify` command writes only under `analysis/$system/equivalence/fresh/`, plus `fresh-cases.json` and `FRESH_EQUIVALENCE.json` beside it (`$system` is the system's name). Real outputs such as records, reports and responses, not just a status line, go in `fresh/legacy/<id>/` and `fresh/new/<id>/`. They are listed in `fresh-cases.json`, with paths relative to that file's folder. Each case has `id`, `input`, `title`, `legacy`, `new` and `mask` fields:

```json
{"cases": [{"id": "F01-out", "input": "F01", "title": "…", "legacy": "fresh/legacy/F01/out.txt", "new": "fresh/new/F01/out.txt", "mask": [...]}]}
```